**Q: Is allowlisting MCP servers by name in Claude Code enough to control what actually runs on a developer's machine?**

No. A name-only list puts no restriction on commands. Consider this policy:

```json
{
  "allowedMcpServers": [
    { "serverName": "github" }
  ]
}
```

Claude Code allows an HTTP server named `github`, and it also allows a stdio server named `github` no matter which command it runs. A server with a different name, such as `other`, is blocked unless it skips the allowlist check.

To constrain what runs locally, add `serverCommand` entries, which stdio servers must then match exactly. For remote servers, `serverUrl` entries play the same role.